`defer_loading` behind tool search was tested by Anthropic against loading every tool definition, using an issue-triage agent on an earlier Claude model. The agent had two tools of its own plus real definitions from public MCP servers, up to 502 tools in total. Loading everything took the run cost from $0.55 to $1.02, while deferring the extras held it at $0.56. Accuracy fell in the same range for both setups, and that model never called a wrong tool. At this scale, unused definitions added expense and did not reduce correctness.